An approval request never arrives. At a print shop, a supervisor confirms each shell command that the file-conversion agent wants to run, but one command, built from text a customer pasted out of a word processor, is rejected before anyone sees it.

This is deliberate behavior in self-hosted Claude Managed Agents. Under the `always_ask` permission policy, your server denies a `bash` call without a prompt when the command holds invisible or control characters, since some of them can hide text. Pasted non-breaking spaces are a likely cause, and so are Windows line endings.

The fix is on the agent's side: have it write any invisible or control character as an escape sequence instead of placing the raw character in the command. An instruction to the agent about pasted text is a good place to ask for this.